Exit `12` with `fetch_refused` tells a script that the MCP Inspector CLI's destination guard refused the address of a Server Card, the JSON document describing a remote MCP server. Exit `4` with `server_card_unavailable` points to the lookup itself: the network failed, the server returned an error, or `--connect-timeout` ran out with no answer. Exit `1` with `usage` and a list of attempted URLs means no card exists at the given URL or at `/server-card` under it. These codes come from runs that use `--server-card`.